An infrastructure consultant, Farid, drafted an onboarding command for Claude Code with six questions, one of which lists seven hosting choices. He wonders whether everything can go to the client in a single prompt.

It cannot, according to the command-development skill in the plugin-dev plugin. One call to the AskUserQuestion tool, which presents questions with labeled options during a slash command, can ask 1 to 4 questions. Each question should offer 2 to 4 options, not more; the skill's design advice is to avoid overwhelming the user with too many choices and to group related options.

Farid therefore needs at least two calls for his six questions. He also trims the hosting list to four, as in the skill's example of AWS, GCP, Azure and Local. A client with a different host can still use "Other", which is provided automatically for custom input.